The Admin role determines who sees link information on the Claude Console's User profiles page, which app owners use with Claude Platform OAuth linked billing (beta). Only members with that role see the **Linked**, **Unlinked** and **Not linked** statuses and the **Unlink** action. **Linked** means that the user profile has an active connection, the record that ties a customer's Claude organization to the profile. **Unlinked** means that the connection has ended, and **Not linked** means that the profile was never linked.